No padding offset has to be subtracted when you translate a point from Claude back to your original image. Scale x by the ratio of original to resized width, scale y by the ratio of original to resized height, and the mapping is complete. This per-axis linear rescale is sufficient because of where the Claude API places its padding: on the right and bottom edges only, away from the top-left origin.